# Troubleshooting: a Claude Code marketplace plugin reports a manifest or hooks error

Both errors below trace back to the plugin's entry in the `plugins` array of `marketplace.json`, the file that defines a Claude Code plugin marketplace.

## `Plugin <name> has conflicting manifests: both plugin.json and marketplace entry specify components`

**Cause.** Three conditions hold at once. The entry sets `"strict": false`, the fetched plugin includes its own manifest at `.claude-plugin/plugin.json`, and the entry declares at least one component field. The component fields are `commands`, `agents`, `skills`, `hooks`, `outputStyles`, and `themes`, and `strict` governs exactly this overlap between entry and manifest. A single component field is enough to stop the plugin from loading.

**Fix.** You have two options:

- Delete every component field from the entry. With `strict: false` and no components on the entry, `plugin.json` is the manifest, just as it would be with `strict: true`.
- Remove `"strict": false` so that the default of `true` applies. Claude Code then combines the entry's components with `plugin.json`, appending all of them except `hooks`, whose matchers replace the manifest's per event.

## `not yet supported in a marketplace entry`

**Cause.** Check the entry's `hooks` field. Claude Code reports an error such as this one when `hooks` is written as a file path or as an array. An entry accepts only an inline object in which each key is a hook event name and each value is an array of matchers.

**Fix.** Rewrite the value as that inline object, or take `hooks` out of the entry. Hooks kept in files belong to the plugin itself, either in its `hooks/hooks.json` or in its `plugin.json`.